# Host, non-host and promoted participant: how local recording starts for each

The Zoom plugin's Windows guide to local recording with the Meeting SDK (in `anthropics/knowledge-work-plugins`) treats participants differently by role. Local recording here means saving meeting audio and video to disk as MP4.

Every path depends on two objects that `initializeRecording(IMeetingService* meetingService)` obtains. `GetMeetingRecordingController()` returns the `IMeetingRecordingController`, and initialization ends with an error message if that pointer is null. `GetMeetingParticipantsController()` returns the `IMeetingParticipantsController`, needed for permission checks.

| Situation | Handler | What the example does |
|---|---|---|
| Host when in the meeting | `onInMeeting` | Finds that `IsHost()` is true on the `IUserInfo` from `GetMySelfUser()` and tries to record directly. |
| Not host when in the meeting | `onInMeeting` | Calls `canStartRecording()` and, if it returns false, waits for `onRecordPrivilegeChanged`. |
| Becomes host later | `onIsHost()` | Calls `attemptToStartRecording()`. |
| Becomes co-host later | `onIsCoHost()` | Calls `attemptToStartRecording()`. |

The guide states that a participant who is not the host needs to request recording permission. The two role-change handlers differ only in the message they print:

```cpp
void onIsHost() {
    std::cout << "Now host - can start recording" << std::endl;
    attemptToStartRecording();
}

void onIsCoHost() {
    std::cout << "Now co-host - checking recording permission" << std::endl;
    attemptToStartRecording();
}
```

A new role does not bypass the check, because `attemptToStartRecording()` tests permission before it starts anything. That test, `canStartRecording()`, runs in a fixed order on the recording controller: `IsSupportLocalRecording()` comes first, and `CanStartRecording(false, 0)` follows. Its first argument, `false`, asks about local recording, and its second, `0`, names the current user.